**Two dispatch paths, one setting**

A plumbing-supply wholesaler routes Claude Managed Agents (beta) sessions from a self-hosted Go loop. Quick stock lookups run in the same process, and large catalog rebuilds go to a sandbox that the loop launches before moving on. The developer asks who should report each work item as stopped.

On both paths the worker does it. `EnvironmentWorker`'s `HandleItem()` (Python: `handle_item()`; TypeScript: `handleItem()`) handles one claimed item and posts the stop signal itself. The CLI command `ant beta:worker run`, a per-session sandbox entrypoint, also posts the stop when the session's work ends.

The work poller (`environments.NewWorkPoller()`) posts a stop by default once the loop body finishes. A loop that calls `HandleItem()`, or launches a sandbox running either one and moves on, should turn that off: set `AutoStop` to `param.NewOpt(false)` (Python: `auto_stop` to `False`; TypeScript: `autoStop` to `false`).